**Letting Claude reach a server that runs on your machine**

Claude's requests to an MCP server come from Anthropic's infrastructure, so a server running only on a developer's machine can't be tested until it has a public address. Providing one opens the server to the public internet: leave its authentication on, and close the opening once testing ends. The recommended approach, for iterating on MCP Apps too, is to run a tunnel, for example `ngrok` or Cloudflare Tunnel, and add the tunnel URL as a custom connector.